**Questions and answers: the finance benchmarks behind Claude Opus 4.6**

*What did Anthropic claim overall?*
Its February 5, 2026 finance article called Claude Opus 4.6 best in class across three dimensions of finance work: research, analysis, and creation.

*Which benchmarks supported the research claim?*
Anthropic pointed to BrowseComp and DeepSearchQA, and reported that Claude Opus 4.6 improved on both. They test a model's ability to pull specific information out of large, unstructured data sources.

*What is Finance Agent, and what was the score?*
Finance Agent is an external benchmark from Vals AI that evaluates models on researching the SEC filings of public companies. Claude Opus 4.6 scored 60.7%, which Anthropic reported as state-of-the-art and as a 5.47% improvement from Claude Opus 4.5.

*Was there a tax result?*
Yes. On TaxEval, also by Vals AI, Anthropic reported Claude Opus 4.6 as state-of-the-art at 76.0%.

*Is Real-World Finance an external benchmark too?*
No, it is Anthropic's internal evaluation. It measures Claude on about 50 investment and financial analysis use cases.

*What kinds of tasks does Real-World Finance contain?*
The use cases span generation and review of spreadsheets, slide decks, and word documents. They reflect work commonly done by analysts in four areas: investment banking, private equity, public investing, and corporate finance.

*How is Real-World Finance run and scored?*
It tests a combination of code execution and tool use agentic harnesses. Scores come from a mix of rubrics and preferences, which gauge finance domain knowledge, the completeness and accuracy of the task, and presentation quality.